`scripts/build_report.py` refreshes the code-modernization plugin's report for a system, and the `modernize-transform` command has Claude run it at the very end:

```
python3 "${CLAUDE_PLUGIN_ROOT}/scripts/build_report.py" $system
```

The refresh is a convenience. If it fails or `python3` is missing, Claude is told to say so in one line and carry on. Just before it, Claude reports four things about the rewritten module: tests passing, cases executed, lines of legacy retired, and where the artifacts are.